An engineer runs an overnight code-maintenance agent on Managed Agents. Some mornings a session has gone quiet, and her Python monitor cannot tell a declined request from trouble with the repository.

Version 1.10.0 (2026-09-30) of the Anthropic Python SDK added what her monitor lacks. Managed Agents session idle events gained a refusal stop reason and `stop_details`, and Managed Agents session errors gained repository error types. On 1.10.0 or later, she checks the idle event's stop reason and `stop_details` for a refusal, and she checks the session error's type for a repository problem.

Her team also uses MCP (Model Context Protocol) tunnels, which were in beta. For those, the same release added a read-only `transport` object to Tunnel and began returning the relay `token` in the create response. The token is one-time, so her code should capture it from that response.